**If I sell merch through the Fourthwall plugin in Claude, I assume I'll have to buy stock up front, ship the boxes myself and pay a monthly subscription. Is that how it works?**

Not according to Fourthwall's listing in the Claude marketplace. Fourthwall says it handles five jobs that it calls "the hard parts": manufacturing, fulfillment, shipping, customer support and sales tax. On cost and stock, the listing's wording is "No upfront costs, no inventory, no monthly fees." By that description you would not hold stock, ship orders yourself or pay a monthly fee. These are Fourthwall's own claims about its service as presented on the plugin's marketplace page.